**`"error"` versus an unset field in the Message Batches API**

`"error"` is the explicit setting that makes a Message Batches API item fail when its thinking blocks do not pass the preserved-thinking check, Claude's match between a replayed block and the history that produced it. With the field left unset, batches behave leniently: no item fails on this check and no diagnosis header is sent. The failing blocks are dropped or, on some models, can be let through. Set `"error"` whenever a mismatch should fail the item.